A domain, in the rules for Sign in with Claude OAuth apps (beta), means a hostname without a leading `www.`. The app's own domain is taken from its homepage, which you set in the Claude Console on the **Appearance** tab or in the **Prove your domain** step. For a homepage at `https://www.example.com`, the domain is `example.com`.